A school district's desktop technician, Imani, has been handed a folder containing a lesson-planning add-on. Forty staff computers run Claude Desktop on 3P, none of them can reach a git server or an HTTPS file host, and she doesn't want to visit each desk with a USB stick.

She can deploy it through the organization plugins directory (`org-plugins/`), the system-wide folder that Claude Desktop loads plugins from:

1. Create the directory on each device, and let only administrators change it.
2. Copy the plugin's folder into the directory with the district's MDM (device management) or software-distribution tool.
3. Relaunch Claude Desktop.

After the relaunch, the plugin appears on the **Plugins** page, where each teacher installs it. The exception is a plugin set to install automatically, which Imani controls with `installationPreference` in the plugin's `.claude-plugin/plugin.json`.